**Traffic looks healthy after our tunnel CA swap. Is that proof setup succeeded?**

*Claude Enterprise MCP tunnel, setup-created CA. I didn't watch the setup log, but tool calls still go through.*

Working traffic proves little here. After a failed setup run, the proxy goes on serving its current certificate until that expires, and the daily renewal stays quiet about the problem until 30 days before that date. If setup failed, correct the error and run it again before you continue.

Then check that the stored certificate authority (CA) signed the stored server certificate. On Docker Compose, the check is:

```bash
sudo openssl verify -no-CApath -no-CAstore -CAfile data/ca.crt data/tls.crt
```

Go on only if it prints `OK`. With any other result, revoke nothing.